**Agent SDK Workshop**

The Agent SDK Workshop, kept in the `anthropics/agent-sdk-workshop` repository, is a set of hands-on materials for building production agents with the Claude Agent SDK for Python. Participants do not write code. Their work consists of three activities: flipping switches, choosing items from lists of components, and writing prompts. The SDK handles the rest.